A second-hand record shop has years of handwritten stock notes, now typed up, that need turning into catalogue blurbs. Its Java developer loops over them with `client.messages().create(params)`, one call per record, and wants to submit them as a group. Searching Maven for a separate bulk library turns up nothing convincing.

Claude Platform calls this batch processing, done with message batches, and the Anthropic Java SDK supports it under the `client.messages().batches()` namespace. That namespace hangs off the same client the shop already uses for single messages:

```java
import com.anthropic.client.AnthropicClient;
import com.anthropic.client.okhttp.AnthropicOkHttpClient;

AnthropicClient client = AnthropicOkHttpClient.fromEnv();

client.messages().batches();
```

The last line is the entry point from which batch methods are called. Batches can also be listed there, with pagination for moving through the results. The SDK artifact is `com.anthropic:anthropic-java`, and it requires Java 8 or later.